`thinking-display-updates-2026-08-18` is the required beta for showing progress updates, Claude's short notes between tool calls, on select models. It goes with each Messages API request, alongside `thinking.display` set to `"updates"`. With the Python SDK:

```python
response = client.beta.messages.create(
    model="claude-opus-5-5",
    max_tokens=16000,
    thinking={"type": "adaptive", "display": "updates"},
    betas=["thinking-display-updates-2026-08-18"],
    tools=tools,
    messages=messages,
)
```

Amazon Bedrock (bedrock-runtime) is the exception in how the beta travels: there it belongs in the `anthropic_beta` array of the request body.